Priya administers Claude for a logistics group. The parent company is on an Enterprise plan, a small subsidiary is on a Team plan, and she needs to know which staff can build dashboards from company data if nobody touches any settings.

The defaults for Claude Data differ by plan. On Team plans, Claude Data and both of its beta features, certified queries and live sharing, are on by default. On Enterprise plans, Claude Data turns on by default on November 20, 2026, unless an owner has already saved a setting, and both beta features are off by default. Owners manage Claude Data in Organization settings > Artifacts, under **Templates**. Certified queries (queries approved by the data team) and live sharing (results served through one person's connections) have their own settings under **Data**.